A proxy or gateway placed between Claude Code and a model provider has to forward streaming response bodies, along with their headers, without changing them. If it consumes or transforms the stream on the way back, Claude Code can receive an empty streaming response and then repeat the request without streaming, so each affected request is sent two times. Such an intermediary is the typical reason for the warning `Streaming response ended before any complete data was received`, and reconfiguring it for unmodified pass-through is the remedy.